The MCP connector, the beta Claude Platform feature that connects the Messages API to remote Model Context Protocol (MCP) servers, supports twenty models. By family, their IDs are:

- Fable: `claude-fable-5-2`, `claude-fable-5-1`, `claude-fable-5`
- Mythos: `claude-mythos-5-2`, `claude-mythos-5-1`, `claude-mythos-5`, `claude-mythos-preview`
- Opus: `claude-opus-5-6`, `claude-opus-5-5`, `claude-opus-5`, `claude-opus-4-8`, `claude-opus-4-7`, `claude-opus-4-6`, `claude-opus-4-5-20251101`
- Sonnet: `claude-sonnet-5-6`, `claude-sonnet-5-5`, `claude-sonnet-5`, `claude-sonnet-4-6`
- Haiku: `claude-haiku-5-5`, `claude-haiku-4-5-20251001`